# Questions and answers: what Claude Code remembers after version 2.1.288

Claude Code 2.1.288 was released on October 2, 2026. Several of its changes concerned things that carry over, such as a draft, a review limit, a compaction setting and an old command name.

**I pressed Ctrl+C and my long prompt vanished. Is it gone?**
No. The release added recovery for this. With the prompt empty, press Up and the draft comes back. Pasted text and images return with it.

**Why does `/code-review` keep reporting only three findings?**
You probably ran it earlier like this:

```
/code-review --max-findings 3
```

The `--max-findings <n>|all` option, new in 2.1.288, reports more or fewer findings than the usual limit. Claude Code reuses your choice until you pass `--max-findings default`.

**How do I see findings beyond the usual limit?**
Pass a larger number or `--max-findings all`. That choice is reused in the same way.

**I set an auto-compact window, switched models and saw a different value. Is that a bug?**
It is the intended behavior. The auto-compact window is the setting for automatic compaction of a conversation, and 2.1.288 changed `/autocompact` to save it per model. Each model keeps its own setting, so the earlier value applies again when you switch back.

**Does `claude project purge` still run?**
Yes. The command became `claude purge` in 2.1.288, but the old name still works and prints a notice. Use the shorter name in new scripts:

```
claude purge
```